**Q: After one query throws, my MCP chatbot resends the broken message with every follow-up. How do I roll it back in Python?**

Record the history length before the query and cut back to it on failure. The chat loop in the Model Context Protocol (MCP) Python client tutorial does it this way:

```python
history_length = len(self.messages)
try:
    response = await self.process_query(query)
    print("\n" + response)
except Exception as e:
    # Drop the failed query so a follow-up doesn't send it again.
    del self.messages[history_length:]
    print(f"\nError: {str(e)}")
```

`self.messages` is the conversation sent to Claude, and `process_query` is the method that adds the query and runs the tool loop. If it raises, the `del` statement removes everything appended since the query began, so the next question doesn't resend it. The error is printed, and the session continues at the next prompt.